# Key order and equality in the Postgres session store

The Claude Agent SDK for Python defines `SessionStore`, a protocol for adapters that keep session transcripts in a backend. An adapter writes entries with `append()` and returns them with `load()`. One reference adapter, `PostgresSessionStore` in `examples/session_stores/postgres_session_store.py`, keeps one row per transcript entry. It is reference code to copy into a project; it is not packaged or maintained as production code.

The adapter's `entry` column has the type `jsonb`, and `jsonb` reorders object keys when a value is read back. Shorter keys come first, and byte order decides after that. As an illustration, an object written as `{"type": "a", "id": 1}` returns with `id` ahead of `type`.

This reordering breaks nothing, because the `SessionStore` contract explicitly allows it. The contract distinguishes two kinds of equality. Byte-equal means that the serialized text is identical. Deep-equal means that the keys and values match, whatever order the keys are in. `load()` is required to return deep-equal entries only, and the SDK never compares stored entries byte by byte.

Key position does matter to one part of the SDK, its lite-parse tag scan. The SDK handles this itself: its `*_from_store` read helpers hoist `"type"` to the first key when they re-serialize an entry, so the scan still works on entries whose keys Postgres has rearranged.

A project with its own need for byte-stable storage can change the column type in its copy of the adapter. The two alternatives to `jsonb` are `json`, which preserves the text as-is, and `text`.